At a robotics startup, Ines maintains the team's catalog of Claude Code add-ons in a GitLab repository nested two subgroups deep. A colleague has just published a new add-on there, and Ines wants everyone to install it without extra steps.

Claude Code 2.1.232 added GitLab support to plugin marketplaces, the catalogs from which plugins are installed. Bare `gitlab.com` repository URLs, including ones with nested subgroups, began cloning the way `github.com` URLs do, and hints shown after a clone authentication failure started naming the actual git host.

The release also changed installation:

```
/plugin install plugin@marketplace
```

This command began refreshing the marketplace first. A newly published plugin, such as the colleague's, installs without anyone running a manual marketplace update beforehand.